`invalid_request_error` is what Claude's token counting endpoint, `messages/count_tokens`, returns when a request includes the MCP connector or a server tool such as web search, web fetch, code execution or tool search. The advisor tool is the single server tool exempt from this rule. The Messages API does accept all of these inputs, and for requests that use server tools or MCP servers its response reports the tokens used in the `usage` object.